**Editing the error screens: copy notes for a linked billing app**

These notes revise the text that an app shows when linking fails in Claude Platform OAuth linked billing (beta). Linking ties a customer's Claude organization to one of the app's user profiles, and failures come back on the app's redirect URI with an `error` and an `error_description`.

**Screen 1: `access_denied` with `the user declined the request`**

Draft: "You cancelled. Changed your mind?"

The draft claims too much. This description does follow a click on **Cancel**, but it is identical when the approval page had no organization to offer, when the app's **Who can link** setting blocks linking, and when the person isn't a test user of an app that isn't live.

Revised: "Linking didn't complete. Check which Claude account you signed in with and your role in the organization you want to link."

**Screen 2: `access_denied` with `the request cannot be approved for this organization`**

Here the cause is known: the selected organization can't approve the app.

Revised: "That organization can't approve this app. Please select another."

**The retry button on screens 1 and 2**

Clicking it should make the app create a new pushed authorization request, the request that starts an approval, and send the person to approve with that one.

**Screen 3: `user_profile_already_linked`, description starting `This organization already has an active connection`**

The organization is connected through another of the app's profiles. By the time this redirect arrives, `auth.claude.com` has asked the person to contact the developer with this error code, so the screen should match that instruction.

Revised: "This organization is already linked. Contact our support team and mention `user_profile_already_linked`."